Readers of an answer about your documents may want to see the exact passage behind every claim, and Claude provides that through Citations. Getting the content to Claude in the first place is a separate matter. If the document is a PDF, Claude can read its text along with its pictures, charts and tables, a Claude Platform feature named PDF support.